Turning an existing Zoom meeting into a template is a write action, and the Zoom plugin's granular scopes reference in anthropics/knowledge-work-plugins gives it `meeting:write:template`, `meeting:write:template:admin` or `meeting:write:template:master`. Seeing which meeting templates exist is a read action, listed with `meeting:read:list_templates` and its `:admin` and `:master` forms. These OAuth scopes belong to the endpoints "Create a meeting template from an existing meeting" and "List meeting templates" respectively.